A two-person team maintains a recipe-planning service for restaurants. They want each restaurant's Claude API traffic attributed separately but would prefer not to hand-edit every place that builds a request.

The Claude API skill bundled with Claude Code includes a `user-profiles` subcommand for this job. User profiles are per-customer IDs that let Anthropic apply a restriction or ban to one end customer. Once the required organization and credentials are ready, the team runs `claude update`, opens Claude Code in the repository that builds their requests, and enters:

```text
/claude-api user-profiles
```

The subcommand proposes a plan and edits code only after they approve it. It also asks before sending API requests to test its changes. An engineer should review the result. The new code sends no IDs until the team turns on the setting that the subcommand names in its final report.